In Claude for Outlook, all chat history can be cleared from Settings at any time. Doing so also deletes what Claude has learned about the user's writing. Signing out of Claude in Outlook deletes both as well, and clearing browser data clears the local store where the history is kept. Two actions leave the history in place: reinstalling the add-in and switching between Claude add-ins.